Amara writes multiple-choice questions for her fifth graders, but nobody picks her wrong answers, so the results reveal little. Her follow-up plan, "go back over last year's content," is too vague to act on.

The k12-check-for-understanding skill from anthropics/k12-teacher-skills draws on one Learning Commons Knowledge Graph call for both problems when the connector is available:

```
find_misconceptions_for_standard(caseIdentifierUUID, subject="Mathematics")
```

The `caseIdentifierUUID` identifies the resolved standard. The call returns research-grounded student errors plus instructional guidance, and the skill gives each a separate job. The errors drive the design of distractors, the wrong answer choices. The guidance turns "revisit prior-grade content" into a named sub-skill or task type.